**Q: We used `allowed_tools: ["tool1", "tool2"]` so Claude could see just two tools on our MCP server. I'm upgrading the connector now. Where does that list go?**

It turns into a two-part allowlist. `tool_configuration.allowed_tools` comes from the deprecated `mcp-client-2025-04-04` version of the MCP connector (beta, Claude Messages API). When you migrate to `mcp-client-2025-11-20`, add an MCPToolset to the `tools` array. Turn everything off through `default_config`, then turn individual tools back on by name in `configs`:

```json
"tools": [
  {
    "type": "mcp_toolset",
    "mcp_server_name": "example-mcp",
    "default_config": {"enabled": false},
    "configs": {
      "tool1": {"enabled": true},
      "tool2": {"enabled": true}
    }
  }
]
```

Each name from the old array becomes a key in `configs` with `enabled` set to `true`. The `mcp_server_name` value is the `name` of the server in `mcp_servers`.